A youth soccer league's volunteer treasurer, Devon, has one long sheet of registration payments. He needs a total per team, a separate area for next season, and a picture of the numbers for the board meeting. He has never been comfortable with formulas and wonders how much of this he can hand off.

With the Google Sheets plugin from the Claude marketplace, Claude can do each kind of work he has in mind. It can look up values, summarize and analyze data, update cells, and write formulas. It can also add rows, columns, and tabs, and it can build charts, filters, and formatting.

Devon links Claude to the payments spreadsheet, since the plugin works on spreadsheets that the user links to. He can then ask for a formula that totals payments by team, a new tab for next season, and a chart for the board.